A Claude Messages API response that stops at a limit identifies which limit it was. If the model ran into its context window limit, `stop_reason` is `"model_context_window_exceeded"`. If generation reached the cap in the request's `max_tokens` parameter, or reached the model's maximum, `stop_reason` is `"max_tokens"`. That second value covers both the caller's cap and the model's, so it does not always point to the number sent in the request.

```json
{
  "stop_reason": "max_tokens"
}
```